The operations team at a logistics firm wants a live console that shows what their agent is doing and flags the actions waiting for sign-off. Their C# developer was about to parse the incoming data by hand and match on strings.

The C# SDK for Claude Managed Agents (beta) already yields typed events. Iterate with `await foreach` over `stream.Enumerate()` and switch on `e.Value`, which holds the concrete event type. For a tool call, `e.EvaluatedPermission?.Raw()` gives the permission as "allow", "ask" or "deny".

```csharp
using var stream = await client.Beta.Sessions.Events.WithRawResponse.StreamStreaming(session.ID);
// Send the user message here.
await foreach (var e in stream.Enumerate())
{
    string? permission = e.EvaluatedPermission?.Raw();
    switch (e.Value)
    {
        case BetaManagedAgentsAgentToolUseEvent call when permission == "ask":
            Console.WriteLine($"Needs sign-off: {call.Name}");
            break;
    }
}
```

This excerpt only displays the paused call. The full loop must also answer it with a confirmation and handle message, idle and terminated events.